A developer at a property agency, Tomas, is asked to automate listing descriptions. The job never changes: read the surveyor's notes, pull out the room details, write a draft, then shorten it for the website. He already does these steps by hand, pasting text into Claude four times in a row.

What Tomas needs is a workflow, one of the two main architectural patterns for applications built with Claude. A workflow is a predefined series of calls to Claude designed to solve a known problem or set of problems. It resembles a recipe, because the developer knows exactly which ingredients are needed and which steps to follow. For Tomas the ingredient is the surveyor's notes, and his four manual steps become four calls to Claude that his application makes in a fixed order for every property.